An irreversible move that turns standalone Claude Design copies read-only across an organization, even private ones, calls for preparation. Four things come first for a Team or Enterprise owner: confirming roles, deciding on the Design systems setting, reviewing Organization-wide sharing, and telling people before starting. The notice also matters because members lose the ability to move several projects at once for as long as the move to Claude is running. These checks all precede the click on "Move everything."